`id` and `display_name` are separate fields in a Claude Models API record because they serve different readers. `id` is the identifier that goes into requests; for Claude Opus 4.8 it is `"claude-opus-4-8"`. `display_name` is the human-readable name, which for that model is `"Claude Opus 4.8"`. The Anthropic Python SDK exposes each as an attribute:

```python
m = client.models.retrieve("claude-opus-4-8")
m.id             # "claude-opus-4-8"
m.display_name   # "Claude Opus 4.8"
```